**`<server>.<key>` configuration keys for bundled MCP servers**

`<server>.<key>` is the form of `--config` key used when a Claude Code plugin ships an MCPB bundle file that declares its own `user_config`. Setting such keys with `claude plugin install` requires Claude Code v2.1.285 or later. For these plugins, an undeclared key produces a message containing `isn't declared in this plugin's userConfig or by its bundled MCP servers.`, and the known keys shown include the server's. One exception applies: a bundle the manifest references by URL isn't read during install, so its keys are missing from the list and the message directs you to configure it in `/plugin`.